**Default on, or case by case?**

*Writing team guidelines for Claude Managed Agents. Should "always enable async tools" be the rule?*

Make it the default for new sessions and deployments, with exceptions. Async tools let the agent continue while tool calls run, and these two situations in your own design call for leaving them off:

- **All work must stop while a person decides.** With async tools, an approval pauses only its own call. If a reviewer is weighing a database migration, the agent may keep doing other things in the meantime.
- **The client already exists.** Async tools change how a client must answer calls, so an existing client shouldn't simply be handed sessions with them enabled.

Platform and model support also matter: leave them off on Amazon Bedrock, on a self-hosted Claude Managed Agents server, and on unsupported models.